**Knowing whether more members remain**

After fetching a page of organization members from the Claude API, a client needs the records themselves and a signal about whether to continue. The records arrive as `BetaOrganizationUser` objects in `data`, and the signal is the boolean `has_more`, which refers to the direction being paged. The boundary IDs `first_id` and `last_id` complete the reply, and either can be null, so code should allow for that. This is the response shape of List Users, the beta endpoint `GET /v1/organizations/users`.